Sofia told her main agent in its system prompt to always answer in British English, and she expected her editing helper to follow that rule and know her style skill too. The helper's output shows neither.

A subagent in the Claude Agent SDK that is not a fork (a fork is one that copies the conversation so far) goes without three things. It doesn't receive the parent's system prompt, it doesn't receive the parent's full conversation history, and it gets no preloaded skill content unless those skills are listed in `AgentDefinition.skills`. Sofia fixes this by putting the rule in the subagent's own `prompt` and naming the skill. In Python:

```python
editor = AgentDefinition(
    description="Edits marketing copy.",
    prompt="You edit marketing copy. Always use British English.",
    skills=["brand-style"],
)
```